**Supplying Google Cloud credentials that Claude Code can load**

Claude Code can authenticate to Google Cloud's Agent Platform (formerly Vertex AI) with a service account key file or with Application Default Credentials from `gcloud`. For a key file, store its path in an environment variable (the path below is a placeholder); for Application Default Credentials, run the login command.

```bash
export GOOGLE_APPLICATION_CREDENTIALS=/path/to/key.json
# or
gcloud auth application-default login
```

Either step is the remedy when Claude Code reports "Could not load the default credentials".